A hobbyist setting up a home media server wants Claude Code to work through a long install without stopping for approval at every command. She also doesn't want it piping an unknown script from the web straight into a shell.

Auto mode fits. It's the Claude Code permission mode in which a classifier model reviews actions instead of you. Start it from the shell:

```bash
claude --permission-mode auto
```

By default, the classifier blocks downloading and executing code, such as `curl | bash`. It also blocks sending sensitive data to external endpoints and running a command with a flag that disarms a safety guard, such as `--insecure`. Ordinary setup work still goes through: read-only HTTP requests are allowed by default, and so is installing dependencies declared in her lock files or manifests.